**Bytes in hand, no file on disk**

*Rust, Anthropic SDK. My web handler receives a PDF in the request body. Can those bytes go to the Files API directly?*

They can. `Upload` has a second constructor for data that is already in memory: `Upload::from_bytes`. It takes two arguments, the bytes and a filename. Follow it with the same `content_type()` call that you would use after `Upload::from_path`, the constructor for files on disk:

```rust
Upload::from_bytes(bytes, "report.pdf")
```

For a PDF, that follow-up call is `.content_type("application/pdf")`. The resulting `Upload` then goes to `client.files().upload(...)`, just as one built from a path does. The type is imported with `use anthropic::Upload;`, and the Files API in the Rust SDK needs no beta header.